**Questions from a new engineer about customer buckets and EFS problems**

*Our company offers Enterprise Frontier Safeguards (EFS) to customers. What does bucket setup for a customer involve on our side?*
Three activities come with it. You can look up buckets, you can reuse a linked workspace, and you can review the setup files that accompany customer bucket setup.

*Is there something I can actually read during setup?*
Yes. Setup files are part of customer bucket setup for an EFS platform, and your team can review them.

*Does it matter who holds the bucket?*
It decides who reviews Safety Cases. If your company holds a customer's bucket, your team does the review. A customer holding its own bucket reviews its own Safety Cases, and you cannot respond to those, although you remain that customer's contact for them.

*What happens if a bucket fails after setup?*
When a bucket fails its daily check, Anthropic usually emails your organization and not the customer. Pass the news to the customer who holds the bucket, so they can fix it in their cloud account. The email alone is not enough to rely on, so ask customers with their own bucket to confirm that new objects keep arriving. On Claude Platform you can also subscribe to customer-owned storage events.

*What other kinds of trouble should I expect to diagnose?*
Troubleshooting for a platform that offers EFS includes three kinds of problem: changes that are refused, controls that are missing, and error codes. For example, registering an organization webhook endpoint can return a 403 or 404 error, which has its own webhook registration fixes. Organization webhooks are available only on Claude Platform.